While reading logs for a property-management app, a developer notices sign-in callbacks that match nothing the server remembers starting. His catch-all handler tries to send every failure back to Claude.

For connector sign-up with Claude (signing in with Claude is in beta), these callbacks need different treatment. The app saves Claude's authorization request under a random value and sends that value as `state` in its own sign-in request to `auth.claude.com`. When the person returns, the server finds Claude's request by that `state` and checks the callback's `iss` value.

Either of these conditions means that the server redirects to an error page on the app's own site, not to Claude's `redirect_uri`:

- The returned `state` matches neither a saved request nor a flow that the product started.
- `iss` is missing or wrong.

The catch-all handler therefore needs a branch for them that stays on his site.